**Q: My plan is to request every Zoom scope we might ever use on day one, so we don't have to revisit it. That's the sensible approach, isn't it?**

The Zoom plugin's authentication guide, in Anthropic's knowledge-work-plugins repository, advises the opposite: request only the OAuth scopes (permissions such as `meeting:read` or `recording:write`) that the app needs. It gives two reasons. More scopes mean more friction for the user, and fewer scopes give the app a better chance of approval. For future features, the guide recommends adding scopes incrementally as the features grow. An app that currently only reads meeting data would request `meeting:read` and add `meeting:write` once it starts creating or updating meetings.